**Upload new version** updates a desktop extension that a Claude Team or Enterprise organization has uploaded. It sits in the three-dot menu on the extension's row in **Organization settings > Connectors**. The chosen file's `manifest.json` must have a higher `version` and the same `name`. For members who installed the extension from the directory, Claude Desktop downloads the update and, when they next open the app, asks whether they want it.